# Handover checklist: inheriting a Claude integration last edited in January 2025

A Messages API integration that went untouched through the first half of 2025 missed several Claude API changes. Each item names something to search for and the dated change behind it.

- [ ] **Model choice.** Look for Claude Opus 3. Anthropic announced its deprecation on June 30, 2025.

- [ ] **Cache control placement.** Cache control marks content for prompt caching. Find where it is set in tool results and documents. On May 1, 2025, the API started to require it on the parent `content` block of `tool_result` and `document.source`. A marker on the last block of `tool_result.content` or `document.source.content` was applied to the parent automatically, for backward compatibility. A marker on any other block inside them produced a validation error.

- [ ] **Requests with no `top_p`.** These rely on the default for nucleus sampling, which went from 0.999 to 0.99 for all models on May 22, 2025, to raise answer quality and decrease tool errors. Setting `top_p` to 0.999 reverted the change. With extended thinking enabled, values between 0.95 and 1 became allowed on the same date.

- [ ] **Placeholder tool definitions.** Code may send `tools` only because the conversation contains `tool_use` and `tool_result` blocks. That requirement ended on February 27, 2025.

- [ ] **Workarounds that suppress tool calls.** February 27, 2025 also brought the `none` option for `tool_choice`, which prevents Claude from calling any tools.

- [ ] **Waiting on tool parameters.** Fine-grained tool streaming entered beta on June 11, 2025, behind the beta header `fine-grained-tool-streaming-2025-05-14`. It streamed tool use parameters without buffering, and also without JSON validation.